**Printing the ID and status of a new S3 registration in Python**

A Python script that registers an Amazon S3 bucket with the Claude Admin API can report two useful values right away: the record's ID and its status type. They are read from `storage.id` and `storage.status.type` on the returned object. For Enterprise Frontier Safeguards (EFS, in beta) customer-owned storage, authenticated with an `org:admin` access token, the method that returns this object is `client.beta.organization.external_storage.create`:

```python
client = anthropic.Anthropic()

storage = client.beta.organization.external_storage.create(
    display_name="Claude retention",
    provider_config={
        "type": "aws",
        "account_id": "111122223333",
        "bucket_name": "acme-claude-retention",
        "region": "us-east-1",
    },
)

print(f"id: {storage.id}")
print(f"status: {storage.status.type}")
```